Forty scenes into a script, a screenplay continuity checker has built up reasoning about who knows what and when. Some projects ran on Claude Fable or Claude Mythos models, others on Claude Opus 5. The developer wants to finish them all on Claude Opus 5.5 or Claude Sonnet 5.5.

Each `thinking` block's `signature` records the model that produced it, and the Claude API first asks whether the current model reads that producer's blocks.

- Claude Fable or Claude Mythos blocks: neither Claude Opus 5.5 nor Claude Sonnet 5.5 reads them.
- Claude Opus 5 blocks: Claude Opus 5.5 reads them, and Claude Sonnet 5.5 does not.
- Claude Opus 5.5 blocks: Claude Sonnet 5.5 does not read them.

The Claude Opus 5 projects keep their reasoning on Claude Opus 5.5. The Fable and Mythos projects lose it on either target: the blocks are dropped as `model_binding_mismatch`, and the request still returns 200.